**Part 1 of `/law-student:cold-start-interview`: "Where you are"**

`/law-student:cold-start-interview` is the setup skill of the law-student plugin in Anthropic's claude-for-legal repository on GitHub. Its Part 1, titled "Where you are" and budgeted at about 1 minute, gathers four things: the student's year (1L, 2L, 3L or LLM), the school type (T1, T2, T3 or T4), this semester's classes, and the bar jurisdiction with a target date if known. For each class, the skill has Claude record the name, the exam format and how far along the syllabus the student is.